**How do I revoke a permission from an installed Claude artifact app, and does revoking undo what it did?**

Use the "Permissions" item, which the Install as app beta offers in three places:

- **macOS:** With the app open, click its name in the menu bar.
- **Windows:** Right-click the app's title bar, or press Alt+Space.
- **Claude Desktop:** While the app is open, go to File > Apps and select the app.

"Report Artifact" is in the same menu when it's available.

Turning off full access doesn't undo changes the app already made. It stops the programs the app started, except any that separated themselves from the app. It can also reload or close the app, so save your work first.